**One of my MCP server's tools never gets used in Claude Code. The server has a pretty long name. Could that matter?**

It can. Claude Code identifies an MCP (Model Context Protocol) tool by a full name of the form `mcp__<server>__<tool>`, and the API accepts at most 128 characters for that name. When the combined name is longer, Claude Code does not send the tool to Claude at all and reports:

```
Tool "mcp__<server>__<tool>" is not sent to Claude: its name has <N> characters and the API accepts at most 128
```

The count covers the whole string, so the `mcp__` prefix, the server name, the separator and the tool name all add to it. A long server name therefore leaves fewer characters for each tool name.